So that users need not list their regulators again, the setup for Anthropic's regulatory-legal plugin can pull regulators and materiality criteria out of a document they already keep. A prior gap-analysis memo, a regulatory-tracking spreadsheet or a watchlist will do, either pasted in or given as a file path. A user who says "no" gets the questions singly, covering the regulators watched, the reason for each, and any unwatched ones that perhaps deserve attention. This step is in the cold-start-interview skill of the claude-for-legal repository.